**Fallback credit error: cannot be combined with `fallbacks`**

```text
fallback_credit_token: cannot be combined with `fallbacks`
```

The Claude API returns this 400 `invalid_request_error` when a retry carries a fallback credit token and also sets `fallbacks`. The token comes from a refused request and is redeemed on a retry under the beta `fallback-credit-2026-07-01`. To fix the error, remove `fallbacks` from the retry request.